`cacheScope: "public"` on an MCP `resources/list` result declares that the response holds no user-specific data. In the Model Context Protocol 2026-07-28 schema it is the counterpart of HTTP `Cache-Control: public`. Any client or intermediary, for example a shared gateway or a caching proxy, MAY cache such a response and serve it across authorization contexts. The only other value the field accepts is `"private"`.

```json
"cacheScope": "public"
```